**Design memo: keeping a reviewer in front of MCP calls**

**Context.** Our agent in Claude Managed Agents reaches a third-party issue tracker through an `mcp_toolset`, the tool entry that grants access to a connected MCP server. Someone proposed switching it to `auto` because approvals interrupt long sessions.

**Background.** A permission policy, written as `"permission_policy": {"type": "..."}`, takes one of three values. `always_allow` runs calls automatically, `always_ask` holds them for approval, and `auto` has the server evaluate each one. Policies cover the agent toolset, MCP toolsets and custom tools alike, although for a custom tool our own application does the executing and so must act on the outcome.

**Decision.** The MCP toolset keeps its default, `always_ask`. Under `auto`, calls to an outside service can run with nobody reviewing them, and the product owner has not asked for fewer approvals. Such a request is the condition for revisiting this.

**What we must build.** When a call needs approval, the session emits `session.status_idle` with `stop_reason.type: requires_action` and waits. Our client answers with a `user.tool_confirmation` event:

```json
{ "type": "user.tool_confirmation", "tool_use_id": "sevt_abc123", "result": "allow" }
```

Despite its name, `tool_use_id` takes the event ID of the triggering event, here an `agent.mcp_tool_use`. That ID begins with `sevt_`; a `toolu_` ID is the wrong value. The same rule holds for `agent.tool_use` and `agent.custom_tool_use`. To make approvals less tedious, the review screen will collect several decisions and submit them together, because one `events` request can carry multiple confirmations.